**Q: I'm new to Salesforce and worried about running out of API calls for the day. Can I check how many are left? I'd also like a rough idea of how many records some objects hold.**

Both are available over the Salesforce REST API. According to the API reference in the salesforce plugin of Anthropic's claude-tag-plugins repository, `GET /limits` returns the org's limits, among them `DailyApiRequests`, `DataStorageMB` and `DailyBulkApiBatches`. Each limit comes with a `Max` value and a `Remaining` value, so `Remaining` under `DailyApiRequests` answers your first question.

For sizes, call `GET /limits/recordCount` and pass comma-separated object API names in the `sObjects` parameter:

```
GET /limits/recordCount?sObjects=Account,Opportunity
```

These record counts are approximate. Both paths are relative to `${SALESFORCE_INSTANCE_URL}/services/data/vXX.0/`.